**Claude Code as an auditor for preserved thinking**

Claude Code can check whether your code is ready for preserved thinking, used by models such as Claude Opus 5.5. Run `claude update` first. Then, in the repository that builds your requests, enter:

```text
/claude-api preserved-thinking-migration
```

The code that needs fixing is anything that changes `system`, `tools`, or an earlier message from one request to the next, since such changes make later thinking blocks fail the prefix check and can bring a 400 error.